**Q: I've uploaded a PDF with the Claude Files API from C# and I have the `FileMetadata` back. Now what? I'd like Claude to summarize it.**

Put the file's ID in a document block and send it next to your instruction. With the Anthropic C# SDK (12.41.0 or later, where the Files API needs no beta header), a `DocumentBlockParam` takes a `FileDocumentSource` whose `FileID` points to the upload. Here `client` is your `AnthropicClient`, `meta` is the upload result, and the message types come from `Anthropic.Models.Messages`:

```csharp
var message = await client.Messages.Create(new MessageCreateParams
{
    Model = "claude-opus-5-6",
    MaxTokens = 1024,
    Messages =
    [
        new UserMessageParam
        {
            Content = new List<ContentBlockParam>
            {
                new DocumentBlockParam { Source = new FileDocumentSource { FileID = meta.ID } },
                new TextBlockParam { Text = "Summarize this document." },
            },
        },
    ],
});
```

The user turn holds two blocks: the document reference and the text request.